**Which headers a credential check accepts**

While writing a small HTTP wrapper for her team's internal tooling, Mei needs to decide which header arguments her "test this stored MCP login" function should expose.

The call she is wrapping is the Claude API beta endpoint `POST /v1/vaults/{vault_id}/credentials/{credential_id}/mcp_oauth_validate`, which probes an MCP OAuth credential in a vault against its MCP server. It lists three headers, and each is marked optional:

- `anthropic-version`, a string
- `anthropic-beta`, an array of beta names
- `anthropic-workspace-id`, a string

Mei gives her wrapper one argument per header and lets `anthropic-beta` take a list. The example calls for this endpoint send `anthropic-version: 2026-10-21` and `anthropic-beta: managed-agents-2026-04-01`, so she uses those values as her wrapper's starting values. The example for Claude Platform on AWS also sends `anthropic-workspace-id`.